**What is a Cowork project for, and will it show up for my teammates?**

*I keep giving Claude the same folders and instructions every time I open Cowork. Someone said projects fix that. Do they sync so my team gets them too?*

A Cowork project does fix the repetition. It gathers what Claude needs for a recurring area of work: local folders to read and write, standing instructions, useful links, and a memory store dedicated to that project. Start a session inside the project, and Claude already has that context in place.

Your teammates won't see it, though. Cowork projects are stored on your own computer. They are not synced to the cloud, and they are not shared with other people.